For the custom evaluations in Anthropic's claude-cookbooks summarization suite to work properly, having Promptfoo available is not enough. Those evaluations (`bleu_eval.py`, `rouge_eval.py` and `llm_eval.py`) depend on extra Python packages that the user installs with pip. Two packages are listed as additional dependencies for this example, and running `pip install nltk rouge-score` adds them: the first is `nltk` and the second is `rouge-score`.